Halfway through setup, an HR director at a hospital staffing firm was pulled into a meeting, and he wonders whether he must begin again. The `cold-start-interview` skill of the `employment-legal` plugin (anthropics/claude-for-legal) decides by reading `~/.claude/plugins/config/claude-for-legal/employment-legal/CLAUDE.md`, and it recognizes four states. If the file does not exist, the interview starts. If the file contains `<!-- SETUP PAUSED AT: -->`, Claude greets him and offers to resume from the part where setup paused. If it has `[PLACEHOLDER]` markers but no pause comment, the template was never completed, so Claude offers to start fresh or to resume where the placeholders begin. If it is populated, with no placeholders and no pause comment, the plugin is already configured and setup is skipped unless `--redo` is given. Running `/employment-legal:cold-start-interview` again applies whichever case fits.